Zero Data Retention and betas limited to selected organizations are both tied to the Anthropic organization that holds them. Setup of Claude Models on Google Cloud (Anthropic managed), the Claude API that Anthropic operates through a Google Cloud project, creates a new organization. A Zero Data Retention arrangement on the company's existing organization does not extend to it. Likewise, a beta that was opened to the existing organization can be used on the new one only if the new organization has the same access.